**Q: Our workflow runs in Claude Managed Agents cost more and take longer than I'd like. I was about to start rewriting the prompt and swapping settings. Where would you begin?**

Begin by reading, and hold off on the edits. With dynamic workflows, the feature that lets an agent run many agents in phases as a background workflow run, the agent writes the workflow itself. You enabled the capability with `workflows: {type: "enabled"}` in the `multiagent` configuration, but the workflow being executed is the agent's own work.

So read the workflow the agent wrote before you change anything. That order holds whichever goal you have: a cheaper run, a faster run, or better results. Your later changes can then respond to what the agent actually set up instead of to a guess about it.